**My agent resends the entire conversation on every call. Doesn't each resend eat into Claude's task budget again?**

Resent tokens are not what the countdown measures. In the task budgets beta on the Claude API (header `task-budgets-2026-03-13`), the countdown shown to the model reflects the tokens Claude has processed in the current agentic loop. Sending that loop's history again on a follow-up request does not charge it a second time.

One consequence is that your own numbers may not match. If your client includes the full conversation history in each follow-up request, the token count you compute client-side might differ from the budget that Claude is tracking.